**Adding abilities when a user connects an app**

Halfway through planning a wedding, a user links her calendar, and the planning assistant should gain scheduling functions on the spot. The developer's code rebuilds the `tools` list mid-chat. On Claude Fable 5.2 that edit fails the prefix check, which tests whether anything before a thinking block has changed, and returns a 400 error.

Mid-conversation tool changes (beta) handle this case. The app adds or removes tools in a `role: "system"` message and leaves `tools` untouched, which helps keep the history append-only.

Send the `inline-tools-2026-09-15` beta header on the Claude API, Claude Platform on AWS, Claude Models on Google Cloud (Anthropic managed), and Microsoft Foundry. A second header, `mid-conversation-tool-changes-2026-07-01`, works for changes that name a tool by reference, on the platforms that support it.